Your current organization might already hold protected health information (PHI) if your company has a Business Associate Agreement (BAA) and Legacy Zero Data Retention (ZDR), so don't answer **No** to its PHI question. The no-PHI record that results can be removed only by Anthropic support. For a linked organization that truly processes no PHI and lacks access to the Enterprise Frontier Safeguards beta on Claude Platform, answering the question is the next step. Scroll to the end of the Verification Portal's **Enterprise Frontier Safeguards** page and click **Change**.